**Q: Running Claude Code inside Emacs `eat`. Synchronized output doesn't seem to get detected. Override?**

Use `CLAUDE_CODE_FORCE_SYNC_OUTPUT=1`. Claude Code auto-detects whether to use synchronized output, and that detection misses some terminals, with Emacs `eat` being one of them. Version 2.1.129, released May 6, 2026, added this environment variable to force-enable synchronized output in such cases:

```bash
CLAUDE_CODE_FORCE_SYNC_OUTPUT=1 claude
```

The variable isn't specific to Emacs. It's meant for any terminal that auto-detection misses, and it needs Claude Code 2.1.129 or later.